A procurement analyst at a large retailer has been asked whether the engineering group can evaluate automated bug review without much new spending. The company has a Claude Enterprise organization, and he is looking for any offer that offsets the cost.

When Code Review became generally available, Anthropic offered Code Review credits of at least $10,000 to eligible Claude Enterprise organizations. Two time limits apply. An organization has to claim the credits by January 15, 2027, and the credits expire 30 days after they are claimed. Since the 30-day period starts at the claim, he would want engineers ready to use Code Review before claiming. The offer names eligible Enterprise organizations only, although Code Review itself is also available to Claude Team organizations. Terms apply, so he should confirm his company's eligibility before counting on the amount.